`commonroom_create_object` is the tool that the Common Room plugin's account-research skill, in Anthropic's knowledge-work-plugins repository, has Claude use to save buying-committee candidates, passing `prospectorContactId`. The save happens only once the user approves the names. If the user asks, Claude also adds the saved people to a segment, under the same approval. After saving, the skill has Claude offer outreach through compose-outreach.